**Q: New to Claude here. Can it look up something we talked about last month, and do I need to set anything up?**

Yes, on a paid plan (Pro, Max, Ultra, Team or Enterprise), on the web, Claude Desktop and Claude Mobile. Searching past chats is on by default once it's rolled out to your account. Ask naturally, such as "What did we discuss about [topic]?" The search uses Retrieval-Augmented Generation (RAG) and appears in your chat as a tool call.

Claude can search all chats outside projects, while project searches are limited to the chats within that specific project. It won't pull information from incognito chats. Search isn't possible if an Enterprise organization uses customer-managed encryption keys, because conversation content is encrypted.